**Q: We manage Claude Code for our organization. A colleague says a managed mod can turn one of our settings into an upper limit. Is that right?**

Your colleague is right, and the mechanism is the `settings.read` hook. According to the claude.com changelog, `settings.read` hooks in Claude Code mods now receive each settings layer, and they can rewrite the merged settings, which are the result of combining those layers. Because the hook sees the individual layers and can change the merged outcome, a managed mod can make an organization's setting a ceiling. The relevant hook is `settings.read`, as distinct from `tool.check`, the event a mod uses to let tool calls through or ask about them.